# Design note: network plan for a move to Claude Desktop on 3P

**Context.** Claude Desktop on 3P is the desktop app with inference routed through a third-party provider. During a move from Claude Enterprise, users pull their claude.ai history through an import wizard until the cutoff date, the last day they can access work in claude.ai.

**Hosts for the import window.** The wizard needs five hosts while a user signs in and fetches an export. Importing a previously downloaded export file needs none. Keep all five open through the cutoff date.

| Host | During sign-in and fetch | Afterward, with the Enterprise Admin Console |
|---|---|---|
| claude.ai | Required | Required |
| hcaptcha.com | Required | Required |
| *.hcaptcha.com | Required | Required |
| api.anthropic.com | Required | Required |
| storage.googleapis.com | Required | Not required for the console |

Deployments on MDM or a bootstrap server need one more check. Auto-updates and other features can use claude.ai and api.anthropic.com, so read the Telemetry and egress documentation before closing those two.

**Tracking progress.** The app logs `desktop_claude_ai_import` each time a user imports claude.ai history, and a sign-in import also records the source organization. Counting these events shows who has imported. Three conditions apply: OpenTelemetry export to your collector, `otlpDesktopLogLevel` set to `info`, and version 2.26454.0 or later.

**Web access for Claude.** Search depends on the provider. Google Cloud and Microsoft Foundry include native search. Amazon Bedrock has none, so a Bedrock deployment adds a search provider. Web fetch in Chat and Cowork is restricted to the hosts the admin allows. Tell users that Claude may only be able to open approved sites.